**Does Anthropic use its own path scheme for transparency log tiles? I'm also unsure what 400 versus 404 means there.**

The scheme is the standard one. For the Access Transparency transparency log (beta), `GET /v1/compliance/transparency_log/tile/{level}/{index}` in the Compliance API uses C2SP tlog-tiles addressing exactly. That covers the path grammar for `{level}` and `{index}`, the `x001/234` form that indexes take in large trees, and the `.p/{width}` suffix for a partial tile, meaning one that has not filled yet.

A `400` means the `level`, `index`, or partial width is malformed. You get `404` for a tile position past the current tree size. The old partial form of a tile that has since filled can also return `404`.